**Q: Two things I want my Claude Code mod to do: suggest its own entries while someone types in the prompt box, and block certain agents that workflows start. Are there hooks for those?**

Claude Code 2.1.292, released October 6, 2026, covered both. For the suggestions, it added `prompt.autocomplete`, an event that a mod hooks in order to add its own rows to the prompt box's autocomplete list. For the blocking, it extended the `agent.spawn` mod hook to include workflow agents. They reach the hook with their run and index, and the mod can refuse them. So hook `prompt.autocomplete` for the first job and `agent.spawn` for the second. Both additions require Claude Code 2.1.292 or later.